**What `cost` in a Claude Approvals classifier budget does**

The `cost` key under `budget` in a classifier's `def.yml` is a stopping point in whole US dollars. Claude Approvals ends the run when its estimated spend reaches that figure, and the actual bill can come out higher. A low value has a side effect: with `cost` under $5, a run on a large pull request can stop before it answers. Claude Approvals is in public beta for Team and Enterprise plans.

```yaml
budget: { time: 300, cost: 5 }
```